**Q: Submitted my Sign in with Claude app. What happens now, and are my testers locked out while I wait?**

Your test users keep their access. An OAuth app for Sign in with Claude (beta) shows **In review** after submission, unless Anthropic approves it immediately. The result usually arrives by email, sent to whoever published the app.

There are two outcomes. **Active** opens sign-in to any Claude user. **Not approved** leaves the app available to test users alone, and the way to request another review is to contact [Anthropic support](https://support.claude.com/en/articles/9015913-how-to-get-support).